An eval run, a check that turn two shows cache reads, and an updated decision record come after every single row converted while bringing a commerce agent onto the anthropics/commerce-agents reference. For the location of the cache reads, the commerce-prompt-caching skill is the guide. The record lives in the project's `CLAUDE.md` under the heading `## Commerce agent decision record`. This per-row routine is laid down by Step 4 of `/review-commerce-agent`, a command of the commerce-builder plugin for Claude Code.